An electrician who does commercial work notices that one company among his suggested prospects has no person's name attached. He wonders whether it was left in by mistake.

The lead-finder skill in Anthropic's Small Business plugin models this case on purpose. The worked example in its output template, which uses made-up companies, includes this third entry:

```
3. **Fairmount Commercial** — 4 buildings, 23 mi · Opened their second
   location in February.
   Contact unknown — general office line only
```

The template's comment on the row is: "Contact unknown, kept anyway, marked honestly." Its reason is that the business owner may already know the company. A prospect with no named contact therefore stays on the list instead of being dropped, with the gap stated plainly, and the electrician can check whether he already knows someone there.